The owner of a neighborhood bike shop wondered whether her results were typical for similar businesses. A friend sitting beside her wanted the same comparison, using figures he had jotted in a notebook.

The `industry-benchmark` skill, included in the "[Retiring] Intuit QuickBooks" plugin in the Claude marketplace, benchmarks the user's connected QuickBooks company against industry peers using their QuickBooks financial data. It carries a condition: it is to be used only when the numbers come from the user's connected QuickBooks account.

The shop owner's books were in her connected account, so her question fit the skill. Her friend's notebook figures did not meet that condition. The connector is retiring, leaving the directory on Dec 22, 2026 and ceasing to work in January 2027.